**The testdino-health skill and the `health` tool**

TestDino's plugins connect Playwright, CI/CD and AI coding agents to a team's test data through the TestDino MCP server. One of the skills in the TestDino plugin, found in the anthropics/claude-plugins-community repository on GitHub at `testdino/skills/testdino-health/SKILL.md`, is called testdino-health. It is a short set of instructions telling Claude when and how to use one TestDino tool, `health`.

Four kinds of request bring the skill into use. A user may want to know whether TestDino is connected, to confirm that their PAT (personal access token) works, to see which organizations and projects are available, or to find the right `projectId`, the identifier of a TestDino project.

The `health` tool answers these requests because of what it confirms. It reports five things:

1. the validation status of the PAT
2. the status of the connection
3. access to organizations
4. access to projects
5. the modules available for each project

Ordering is the skill's other concern. Its description ends with the sentence "Always call this first when the project context is ambiguous before any other TestDino tool." The guidance in the body of the skill states a matching rule for project-specific work: if `projectId` is unknown, Claude is to begin with `health` and move to the project-specific action afterward. Both rules carry a condition. The first applies when it is unclear which project is meant, and the second applies when the identifier has not yet been established.